**Q: Funny thing happened: my MCP server hinted `claude-3-sonnet` in a sampling request, and the response came from a Gemini model. Is the client broken?**

That client is behaving within the specification. In Model Context Protocol (MCP) Sampling, hints are a server's advisory suggestions about which model to use, and a client MAY map them to equivalent models from a different provider. A client that has no access to Claude models but does have Gemini might, for instance, map a `claude-3-sonnet` hint to `gemini-1.5-pro` because of similar capabilities. The `model` field of the sampling result tells you which model generated the message.

Sampling is deprecated as of protocol version `2026-07-28`, and existing implementations SHOULD migrate to integrating directly with LLM provider APIs.